# Troubleshooting: an upload from Claude to a connector doesn't complete

These entries cover remote MCP servers that receive files from Claude through the experimental `io.modelcontextprotocol/files` extension. In an upload, the first tool call returns an upload request, made of targets (where to send each file) and a `requestState` value. Claude sends the files and then calls the tool a second time.

**The call never reaches the server.** Count the files. One upload call holds 10 at most, and a larger call isn't delivered. Claude Code sends up to 8. Downloads have a cap of 10 files for each result as well, but there Claude keeps going and leaves out the extras.

**Claude says that it doesn't know whether the tool ran.** Check the server's response times. Every call must be answered in 60 seconds, and that applies separately to the first and the second call of an upload. A Claude chat adds an overall allowance of about 200 seconds for both calls and all their files. Going over it produces the same message or a failed upload.

**Claude refuses the upload request.** Look at the target's form and at `requestState`. A form is allowed 32 fields, names up to 128 bytes, values up to 8,192 bytes, and 65,536 bytes in total, and Claude refuses a request that exceeds these. A `requestState` that isn't under 32,000 ASCII characters can be refused too.

**Claude refuses a response.** Measure its size. A response that asks Claude to send a file, finishes an upload, or returns a file needs to be under 1,000,000 bytes with room to spare. The file's own bytes at the target are outside that count.